A crossword-construction tool's staging server jumps to its login form so quickly that the developer can't edit the address bar. She wants to imitate someone choosing Claude as their login while adding the tool's connector.

For connector sign-up with Claude, a beta service, you simulate that choice by hand. As the test Claude account, add your test server to Claude as a custom connector and connect it. When the browser reaches your authorization endpoint, append `&idp_hint=claude` to the URL and load it again. That parameter is what **Continue with Claude** adds to Claude's request:

```text
https://auth.example.com/authorize?response_type=code&client_id=CLAUDE_CLIENT_ID&...&idp_hint=claude
```

`CLAUDE_CLIENT_ID` is the client ID that your server uses for Claude, not your OAuth app's client ID. When the endpoint redirects at once, as hers does, copy its URL from the browser's network panel.